Without a local target, cloudflared has nowhere to send the traffic arriving through an MCP tunnel (research preview on Claude Platform). The caller's side of this failure is an HTTP 500 response, and cloudflared's side is the log line `No ingress rules were defined`. Seeing that pair, update the cloudflared service with two additions, `--url http://localhost:8080` and `network_mode: "service:mcp-proxy"`.